**Terms and header to check before resuming Claude turns**

A team that plans to pick up unfinished Claude turns with a token is adopting a beta capability. Anthropic provides it under whichever agreement the team holds, such as the Commercial Terms of Service, together with the Beta Services section in the Service Specific Terms. On Claude Platform the capability is called Resumable Messages, and the beta header that belongs to it is `resumption-2026-10-08`.